**Love the eval we built for our Claude support bot, hate the price tag on a full run. Do we have to scrap it?**

No, there are three levers for bringing the cost down:

1. **Cheaper judge.** If a model grades the outputs, switch that judge to a less expensive model.
2. **More caching.** Cache more aggressively.
3. **Fewer, better cases.** Trim the input set to the discriminating cases, the ones whose pilot results carry signal, and drop those that always pass or always fail.

Trimming has a condition: iterate on the trimmed set, but still run the full set once on the baseline and once on the final winner. It also changes the case count, so redo the cost estimate afterward.